**If I already hold a role ID, must I page through every role in the organization to find it?**

No. The Compliance API has two endpoints for role records. Get Compliance Role returns one role by ID, which fits your case. List Compliance Roles returns a paginated list of the roles defined on one organization, and suits the times when you want all of them:

```bash
curl --fail-with-body -sS \
  "https://api.anthropic.com/v1/compliance/organizations/91012d09-e48b-438e-a489-1bebfd8fa6f9/roles" \
  -H "x-api-key: $ANTHROPIC_COMPLIANCE_ACCESS_KEY" \
  -H "anthropic-version: 2026-10-21"
```

The path pattern is `GET /v1/compliance/organizations/{org_uuid}/roles`, where `{org_uuid}` is the `uuid` value from List organizations. Each of the two role endpoints requires a Compliance Access Key with the `read:compliance_org_data` scope.